Two partners in a landscaping business disagree. One wants their new quoting routine to start only on an exact request, so it never interrupts. The other wants Claude to bring it up whenever a job estimate seems to be the topic.

Anthropic's Small Business plugin sides with the second partner. Its skill authoring reference advises leaning toward over-triggering when writing a skill's description, the text that decides whether the skill fires. The reasoning compares the two possible mistakes. A skill that fires when it wasn't needed costs one sentence. A skill that stays silent when it was needed costs the owner their afternoon, and the owner concludes that the whole thing doesn't work. The partners therefore write the trigger half of the description broadly, including the various phrases they really use for quotes and estimates.